US and Global were the endpoints on offer to Google Cloud customers using Anthropic's managed route to the Claude Platform as of October 22, 2026. Those are the only two that Anthropic named in the announcement published that day, which declared general availability for the service known as Claude Models on Google Cloud (Anthropic managed).